**Worked Example: Walking a Team Through a Pull Request with Explain by Scrimba**

A developer has opened a pull request (PR), a set of proposed code changes, and wants colleagues to understand it before review. The developer has added Explain by Scrimba, a plugin from the Claude marketplace whose purpose is to let a user ask their agent to explain anything as an instant narrated slideshow. A git branch or PR is one of the subjects Scrimba lists for it, alongside concepts, documents, architectures and codebases.

The developer asks the agent to explain the PR. The plugin's explain component handles this kind of request by creating what Scrimba calls a video explainer. According to Scrimba, the video is generated instantly and rendered live on scrimba.com. It can draw on these elements:

- narration
- animations
- mermaid diagrams, which are diagrams written as text and drawn from it
- LaTeX maths, meaning formulas typeset with the LaTeX notation
- precisely composed code walkthroughs

For a PR, the code walkthroughs are the element that most directly matches the material, while a diagram can show how the changed parts relate to each other.

Scrimba states that these slideshows are built live with animations, diagrams, maths and code, and that they arrive at a shareable scrimba.com link. The developer can pass that link to the reviewers so they can watch the explanation.